# How `prompt.context` Differs by Mode in the agents-md Mod

Claude Code's engine passes its list of instruction files to hooks on the `prompt.context` event, each file with a kind: `managed`, `user`, `project`, `local` or `memory`. The built-in agents-md mod changes that list according to its `instructionFiles` option. Under `claude-md` it adds nothing; the other three modes compare as follows.

| Mode | Effect on the list |
| --- | --- |
| `claude-md-or-agents-md` | Adds `AGENTS.md` files unless the project has its own `CLAUDE.md` |
| `claude-md-and-agents-md` | Adds `AGENTS.md` files beside `CLAUDE.md` |
| `managed-only` | Removes `project`, `local` and `user` files, matching when one is present |

The two adding modes share one procedure. A `$.fs.ancestors` walk finds each `AGENTS.md` above the working directory, and the hook returns it with the kind `project`, followed by a separate entry for every `@` import. Anything the engine already has, matched by path or by content, is omitted. Each file goes where a project file of its directory stands: root first, ahead of the first deeper project file, otherwise after the last project file, and before memory. When a hook above has rewritten the `claudeMd` text, so that the mod is handed unknown files, it adds nothing.

Only `claude-md-or-agents-md` stands down for a project's own `CLAUDE.md`. It looks among the handed files and, failing that, walks `$.fs.ancestors`, which means a `CLAUDE.md` that the engine loaded and then withheld still counts. When it does load files, it names them in the debug log through `$.ui.log` with `to: "debug"`:

```
no CLAUDE.md found; AGENTS.md loaded: <paths>
```

Nothing appears in the transcript. The line is written once, and again after a move to another project root.